During a code review, Kenji notices that a colleague copied a request path from a sample workflow. He wonders whether the sample can be trusted for the exact spelling, or whether there is a better place to confirm it.

The Zoom plugin, a partner-built Claude plugin in the anthropics/knowledge-work-plugins repository, separates these two jobs. In its rest-api skill, the reference file `revenue-accelerator.md` is meant for endpoint discovery and inventory of the Zoom Revenue Accelerator API. Its methods and paths are generated from the official Zoom API Hub `paths` object. The file says the skill's `../examples/` folder is for orchestration patterns and is not the canonical source of path names.

Kenji therefore checks the copied path against the tables in `revenue-accelerator.md`, and leaves the examples folder as the place to learn orchestration patterns.